**Incident write-up: compaction text in the application log of a C# service**

*Background.* The service calls Claude through the beta Messages endpoint of the Anthropic C# SDK with compaction, a beta context-management edit, switched on. Replies arrive as a `BetaMessage` whose `Content` is an `IReadOnlyList<BetaContentBlock>`, a discriminated union of 18 variants. Code finds out which variant it holds through a `TryPick*` method that fills an `out` variable.

*What happened.* An engineer wanted evidence that compaction was running and added this line inside the response loop:

```csharp
Console.WriteLine(compaction.Content);   // wrong
```

The `Content` of a `BetaCompactionBlock` can hold secrets. It must not be shown to anyone or written to a log, so the line was removed as soon as it was noticed.

*What the engineer needed.* Two signals were available without printing the text. The first is whether compaction worked: `Content` is null when compaction failed, so a null test answers the question. The second is how many tokens context editing cleared. That figure does not live in any content block. It is `ClearedInputTokens` on each entry of `resp.ContextManagement.AppliedEdits`, and since `BetaMessage.ContextManagement` is nullable, it needs a guard before it is read.

*Fix.*

```csharp
foreach (BetaContentBlock block in resp.Content)
{
    if (block.TryPickCompaction(out BetaCompactionBlock? compaction))
        Console.WriteLine($"compacted: {compaction.Content is not null}");
}

if (resp.ContextManagement is { } ctx)
{
    foreach (var edit in ctx.AppliedEdits)
        Console.WriteLine($"cleared {edit.ClearedInputTokens} tokens");
}
```

The log now carries a boolean and a token count, and a `compacted: False` entry marks a failed compaction.